**Go SDK, Managed Agents: my agent has a custom tool named `ant__sync`. Can I leave `Tools` out of an update and deal with the name later?**

No. In Claude Managed Agents (beta), an agent that has a custom tool starting with `ant__` accepts an update only if that update sends the tool list without the offending name. Leaving the list out doesn't satisfy the rule, and neither does resending it with `ant__sync` still in it. In Go and C# the field is `Tools`; elsewhere it is `tools`. Make the cleanup part of your next update: drop the tool, or rename it to something like `storage_sync`. A replacement name can't begin with `ant__` or `mcp__` or match a built-in agent tool's name.